Advertisers who want to run their ad campaigns from inside Claude can do so through Adspirer's hosted MCP server, where MCP stands for Model Context Protocol. The listing describes using that server to manage ads on platforms such as Google Ads, Meta Ads and Amazon Ads. The plugin that provides this route appears in the Claude marketplace under the name Adspirer Advertising Agent.